Seven tool names begin with `token_`: `token_current_top_holders`, `token_discovery_screener`, `token_info`, `token_ohlcv`, `token_quant_scores`, `token_recent_flows_summary` and `token_who_bought_sold`. Three begin with `address_`: `address_counterparties`, `address_portfolio` and `address_related_addresses`. The remaining three are `general_search`, `smart_traders_and_funds_token_balances` and `wallet_pnl_summary`. Together these are the 13 data tools that bring onchain crypto data into Claude through the Nansen plugin. Each is read-only, and using them consumes Nansen API credits.